**datarobot-agent-llm-selection**

`datarobot-agent-llm-selection` is a skill included in the DataRobot Agent Skills plugin in the Claude marketplace. It is used when the user wants to configure LLM (large language model) integration for a DataRobot agent application. The skill helps to change the LLM model, and it helps to switch between the LLM integrations that the project supports. LLM Gateway is one of the integrations its description names.